Marcus curates his company's catalog of Claude Code plugins. He wants to attach an extra agent to a plugin that another team wrote, without editing their files.

He can do it from the plugin's marketplace entry, its listing in the marketplace. An entry accepts its own fields, including `strict`, plus every field of the `plugin.json` manifest except the directory listing fields. Component fields such as `agents` and `skills` are therefore valid in it.

The `strict` field decides whether the entry may add components to a plugin that has its own `plugin.json`, and it defaults to `true`. Left unset or `true`, it lets Claude Code load the manifest and append the entry's `agents`. With `strict: false`, the same declaration is a conflict and the plugin fails to load. Marcus leaves the default in place.